Compaction has one step in a migration to Claude Opus 5.6: leave room for long summaries. The step applies to any Messages API application that uses compaction. It doesn't depend on the starting model, so it holds when you come from Claude Opus 5.5, from an earlier Opus model, or from Claude Sonnet 5 or later.